`--resume` was improved in Claude Code 2.1.94, released April 7, 2026, for repositories with several worktrees. When the session belonged to another worktree of the same repository, the flag resumed it directly. Before that version, Claude Code had printed a `cd` command in this situation instead of resuming the session.